The clinical-trial-protocol-skill in Anthropic's life-sciences repository offers two modes, both starting from an intervention idea, which is a device or a drug. Research Only Mode covers Steps 0-1 of the workflow. Full Protocol Mode covers Steps 0-5. The two modes share their first two steps, collecting the intervention information and researching similar protocols, and Full Protocol Mode continues through four more steps to write the protocol itself.